**A second `trap ... EXIT` in a `spawn-runner` hook**

A second `trap ... EXIT` replaces the first. In a shell `spawn-runner` hook, which starts on-demand runners in Claude Code self-hosted environments (public beta on Team and Enterprise plans), it would remove the trap that turns failures into the retryable exit 1. Merge the two, placing cleanup commands directly after `rc=$?;` and ending each with `|| true;`. Here `your-cleanup-command` is a placeholder:

```bash
trap 'rc=$?; your-cleanup-command || true; [ "$rc" -eq 0 ] || [ -n "${PERMANENT:-}" ] || exit 1' EXIT
```

Cleanup then runs on failure as well as success, and a failing cleanup command doesn't set the hook's exit status.